**I'm writing my own verifier for Anthropic's Access Transparency log. What does one full run look like, start to finish?**

A complete run against the beta transparency log, read through the Compliance API, has eight steps in this order:

1. Fetch the verifier key set.
2. Establish the latest checkpoint (the signed statement of the log's contents).
3. Check the checkpoint's origin line.
4. Verify its signatures.
5. Prove the log only grew by appending.
6. Prove each new event is included.
7. Re-check events you saw before.
8. Save the verified checkpoint and a record of each verified event.

What you save in step 8 does two jobs: it is your evidence, and it is where the next run begins.